Requesting a specific language for Zoom RTMS speech-to-text means supplying a number in `src_language`, such as `src_language: 9` for English. In ascending order, the other common values are 4 for Chinese (Simplified), 5 for Chinese (Traditional), 13 for French (France), 14 for German, 20 for Japanese, 21 for Korean and 28 for Spanish. The Zoom plugin for Claude collects them in a table headed "Language IDs (Common)" in its RTMS media-types reference.